An animal shelter turns volunteers' intake notes into adoption profiles, with a small link beside each detail showing the sentence behind it. One profile page crashed because the code reached for a reference that wasn't there.

The shelter uses the citations feature of the Claude API and prompts for one "field: value" line per detail. With this approach, the API does not guarantee that a field has a value, and it does not guarantee that a field has a citation. The final parsing step is therefore a check for both: a value, and at least one citation. In Python, with `parsed` mapping each field name to its value and citation list:

```python
fields = ["breed", "age"]
incomplete = [
    name for name in fields
    if name not in parsed or not parsed[name][0] or not parsed[name][1]
]
```

The shelter holds any profile with incomplete fields for a volunteer to review.